`mcp__plugin_<plugin-name>_<server-name>__<tool-name>` is the name format for Model Context Protocol (MCP) tools inside a Claude Code plugin. The tool-usage reference of the mcp-integration skill, part of the plugin-dev toolkit in anthropics/claude-plugins-official, states that an MCP server's tools become available under this format once the server is configured. From then on, the plugin's commands and agents can use them just like built-in Claude Code tools.

```
mcp__plugin_<plugin-name>_<server-name>__<tool-name>
```